Two situations start a supplier sourcing event in the Claude for Manufacturing plugin. In the first, a quality finding from `root-cause-capa` leads to a search for an alternate source, the closing stage of what the plugin calls Chain 5, running from a supplier-caused escape to an alternate source. In the second, a quote requires a price for outside processing or a bought-in item, and the bid that the buyer awards goes back to `quote-build`. The skill that handles both is `supplier-quote-request`.